Choosing where to build AI agents and choosing cloud infrastructure need not be one decision, yet most enterprises handle them as if they were. That argument came from Quantium's Justin Spratt during Anthropic's Q&A about Claude Enterprise. His words were blunt: "They treat it as a single decision. It isn't." In his view, nothing technically requires the agent layer to be tied to the infrastructure layer, and most enterprises have not noticed this yet. Quantium is an AI and data analytics company headquartered in Australia.